A seven-role Terraform file is destructive in one situation. Customer-owned storage for Enterprise Frontier Safeguards (beta) on Amazon S3 gives Anthropic access through IAM roles, and earlier setup files created roles with fixed names, such as `anthropic-efs-ingest`. Applying a file that creates seven roles inside such a setup's Terraform folder deletes the fixed-name roles, which cuts off Anthropic's access. If your fixed-name setup has passed **Test setup** in the Claude Console, leave both the setup and its storage destination as they are.